**Migration memo: carrying `ant` completion along when you change shells**

Our team is loosening its bash-only rule, so people who use `ant`, the Claude API command-line tool, will be moving to other shells. The CLI ships completion scripts for four of them: bash, zsh, fish and PowerShell. The command `ant @completion` generates a script when given a shell name, which is one of `bash`, `zsh`, `fish` or `pwsh`.

Anyone changing to a new Mac at the same time should first install the CLI with Homebrew and check that it is there:

```bash
brew install anthropics/tap/ant
ant --version
```

**Staying on bash.** The script goes into the completion directory under `/etc`:

```bash
ant @completion bash > /etc/bash_completion.d/ant
```

**Moving to zsh.** Write the file `_ant` into the first `fpath` directory. Afterward, either restart the shell or run the second line:

```bash
ant @completion zsh > "${fpath[1]}/_ant"
autoload -U compinit && compinit
```

**Moving to fish.** One command is enough:

```bash
ant @completion fish > ~/.config/fish/completions/ant.fish
```

**Moving to PowerShell.** Two details change. The shell name is `pwsh`, and `@completion` is written inside single quotes. This line loads completion:

```powershell
ant '@completion' pwsh | Out-String | Invoke-Expression
```

To have completion persist across PowerShell sessions, append the script to your profile:

```powershell
ant '@completion' pwsh >> $PROFILE
```